**Q: Which Knowledge Graph tools does the differentiation skill have for math?**

Anthropic's `k12-lesson-differentiation` skill lists six Learning Commons Knowledge Graph tools as available for Mathematics:

- `find_standard_statement` resolves the standard by code or keywords.
- `find_standards_progression_from_standard` finds the prerequisite and forward standards.
- `find_misconceptions_for_standard` returns misconceptions for the standard.
- `find_learning_components_from_standard` returns sub-skill descriptions.
- `find_curriculum_lessons` looks up an Illustrative Mathematics lesson.
- `find_materials_for_lesson` retrieves the materials of that lesson.

The last two are conditional. The skill uses them only when Illustrative Mathematics is the confirmed curriculum and the teacher named the lesson without uploading or linking it.